What an orchestration mode gives an agent on the Claude API is session-wide permission to hand work to parallel subagents. While the mode is active, the intended flow for each substantive request is that the model scouts the task on its own and then delegates by default. The price is paid in tokens: one request can spawn many subagent conversations, which multiplies usage, so the mode should be reserved for work that justifies the cost. It relies on mid-conversation system messages, which only some models and platforms support.